Which organization members can open a Smart Report by link, and whether those members can see findings attributed to individuals, are both adjustable. An organization admin can adjust them, as can the report's delegate, the member who ran it with the organization's permission for a limited scope. In the Compliance API feed at GET `/v1/compliance/activities`, such an adjustment appears under the type `claude_insights_report_sharing_updated`.